**Q: I updated `guest_policy` on the workspace, so no running Claude Tag sessions are affected, correct?**

Only at first. The guest policy controls what Claude does while a Slack guest is in a channel. A workspace-level change ends no session immediately, but a session in a channel that inherits the policy can end when it next receives a message.

Channel-level changes act sooner. They can end that channel's running sessions, including when the change comes through Set Up Slack Channel. The sessions end in the background and the response returns without waiting, so a successful response doesn't show that they've finished ending. The Claude Tag API is a beta offered to Claude Enterprise organizations only.